**Reading the prefixes `pluginver_` and `plugin_`**

Two similar-looking identifiers come back when a new Plugin version is uploaded. In a sample response, `pluginver_01KaZmQpRsTuVwXyZ2b4c6d8` names the version and sits in `id`, whereas `plugin_01JyHfbRkZvD1gW7oTqXc3Ne` names the Plugin and sits in `plugin_id`. The `plugin_`-prefixed value is also the kind that goes in the path of Create Plugin Version, `POST /v1/organizations/plugins/{plugin_id}/versions`. That endpoint is part of the Plugins API, offered solely to Claude Enterprise organizations and withheld from Claude Platform (Claude Console) organizations and any with HIPAA readiness enabled.